# Release checklist item: a Claude Opus 4.5 job bound for Microsoft Foundry

**The change under review.** A nightly job that summarizes support tickets runs against the Claude API through the Python SDK. The team plans to move it to Microsoft Foundry hosted on Azure. The job uses extended thinking, the deprecated setting in which each Messages API request carries a token budget for Claude's reasoning:

```python
import anthropic

client = anthropic.Anthropic()

response = client.messages.create(
    model="claude-opus-4-5-20251101",
    max_tokens=16000,
    thinking={"type": "enabled", "budget_tokens": 10000},
    messages=[{"role": "user", "content": "Summarize the themes in these tickets: ..."}],
)
```

**Finding.** This request is valid on the Claude API, but that result does not transfer. Support for `budget_tokens` is decided by the model and the platform together, and Foundry hosted on Azure lists exactly one model for extended thinking, Claude Haiku 4.5. Claude Opus 4.5 is absent there, as it is on the Amazon Bedrock offering that is not bedrock-runtime.

**Ways to clear the item.**

1. Keep the model and change the hosting. Foundry hosted on Anthropic has extended thinking available for Claude Opus 4.5. So do Amazon Bedrock (bedrock-runtime), Claude Platform on AWS, and Claude Models on Google Cloud, both Anthropic managed and Google managed.
2. Keep the hosting and change the model. Claude Haiku 4.5 has available status on Foundry hosted on Azure and on every other listed platform, which no other model matches. After the switch, tune the budget again from the results, reading `usage.output_tokens_details.thinking_tokens` to see how much thinking was used.

**Note for the backlog.** Either path leaves the job on a legacy feature. Claude 4.7 and later models return a 400 error for this request shape, and adaptive thinking is the recommended alternative.